Many problems found while auditing a Claude API eval need only a minor edit to the harness or grader, and leaving them as comments in a report does less than fixing them. Typical edits are normalising values before they are compared, randomising A/B, pinning a seed, and adding a `status` field. Findings of that size fall under the reporting rule of offering to fix rather than only flagging: where the change is small, make it.